**I work in sales, not venture capital, and I assumed Crunchbase's connector for Claude was only meant for investors. Is that right?**

No, the intended audience is wider than that. Crunchbase names three groups for Crunchbase MCP, its listing in the Claude marketplace that brings private market data and predictive signals into AI tools and agents. Those groups are investors, go-to-market teams and product builders. Crunchbase then extends the description to "anyone else who needs answers, not just search results." Investors are the first group it mentions, but go-to-market teams are named right after them, along with people who build products.